`replay-user-messages` is an extra argument in the Claude Agent SDK that is required to get user message UUIDs in the response stream. File checkpointing uses those UUIDs as checkpoints, so an app that wants to capture them sets this argument alongside the checkpointing option. The key's value is `None` in Python and `null` in TypeScript.

```python
options = ClaudeAgentOptions(
    enable_file_checkpointing=True,
    extra_args={"replay-user-messages": None},
)
```

```typescript
const opts = {
  enableFileCheckpointing: true,
  extraArgs: { 'replay-user-messages': null }
};
```